**Sent the beta header, is that enough?**

*I added `resumption-2026-10-08` to my Claude API request. Does that switch on Resumable Messages?*

You need one more piece. A request enables the Resumable Messages beta with both the `anthropic-beta` header value `resumption-2026-10-08` and a `resumption` parameter whose type is `enabled`. The first request of a turn has no token. In the Python SDK, where `betas` sets the header:

```python
import anthropic

client = anthropic.Anthropic()

with client.beta.messages.stream(
    model="claude-opus-5-6",
    max_tokens=32768,
    messages=[{"role": "user", "content": "Write a full manual on Git branching."}],
    resumption={"type": "enabled"},
    betas=["resumption-2026-10-08"],
) as stream:
    response = stream.get_final_message()
```

If the API pauses the turn, the response includes the resumption token for your next request.